**How-To: Four Gates on the Way to a Compliance API Test Environment**

Check each gate before spending time on the next one.

**Gate 1: Is the Activity Feed enough?** The Activity Feed is the Compliance API's record of organization activity. If it is all you need to test, skip Claude Enterprise entirely. Have an organization admin enable the Compliance API on an eligible standalone Claude Console test organization, then query the feed with a new Admin API key. Enablement follows the same process that production organizations use. Stop if `platform.claude.com/data-controls/compliance` returns a page-not-found error or lacks a **Compliance API** section, because that organization is not eligible for self-service enablement.

**Gate 2: Do you have both organizations?** Testing every endpoint takes a Claude Enterprise sandbox organization plus a Claude Console organization under one parent. Ask your Anthropic representative for the first. Create the second yourself at `platform.claude.com` with the same email address. On an existing Claude Enterprise organization, the primary owner can enable the Compliance API in claude.ai directly.

**Gate 3: Can you link them?** Sign in as the Claude Enterprise primary owner, open **Organization settings**, and go to Organization and access (`claude.ai/admin-settings/organization`). Look for **Merge organizations**. Two prerequisites make it appear: a parent organization and a verified domain, which comes from the **Verify your domain(s)** step in SSO setup. It stays hidden in a hybrid deployment, or when the parent is enrolled in Centralized Management.

**Gate 4: Do you hold both keys?** After linking, create an Admin API key for Activity Feed calls and a Compliance Access Key for the chat, file, project, and session endpoints.